**Testing the client's link to Anthropic on a Compose host**

A request just failed on your Docker Compose install of a Claude Enterprise MCP tunnel, and you need to know whether the tunnel client can connect to Anthropic before examining the TLS handshake or routing. The tool for that is the `doctor` command, found in the "The tunnel client never connects" troubleshooting case. Its result determines which case you follow next, and a pass also has a case to follow. For a research preview tunnel, the step is valid from release 3.0.0 on.